"Agent triggers in the wrong scenarios" is one of the debugging entries in the plugin-dev agent triggering guide for Claude Code plugins. It has a single check: whether the scenarios written in the agent body (its "When to invoke" section) match the agent's actual capabilities. The fix is to rewrite those scenarios so that they match what the agent actually does.